Security teams evaluating the desktop deployment of Claude for Government, and customers wanting to configure the product securely, were promised a public-facing document for that purpose. When Claude Code and Claude Cowork launched in Claude for Government Desktop on July 7, 2026, Anthropic announced that it was publishing this document, which is titled the FedRAMP Secure Configuration Guide.